Halfway through the morning, an engineer at a real estate listings site notices that the prompt behind last night's bulk run of property blurbs contains a typo. The Go job submitted everything asynchronously at half price, and the engineer wants to call the run off rather than wait for bad copy.

The run is a batch on Claude's Message Batches API, and the Claude Go SDK cancels it with `client.Messages.Batches.Cancel`. Three arguments go in: the context, the batch ID and a `MessageBatchCancelParams` struct. That last struct is required even with no fields set, as with every batch service method that takes a batch ID.

```go
canceled, err := client.Messages.Batches.Cancel(ctx, batch.ID, anthropic.MessageBatchCancelParams{})
if err != nil {
    log.Fatal(err)
}
fmt.Println(canceled.ProcessingStatus)
```

Here `batch` is the value returned earlier by `client.Messages.Batches.New`.